`@anthropic-ai/aws-sdk` is the TypeScript package for Claude Platform on AWS, the Anthropic-operated access to Claude through AWS infrastructure. The command `npm install @anthropic-ai/aws-sdk` installs it. Its default export is imported as `AnthropicAws` and instantiated with `new`, and the resulting client is used like the regular Anthropic client.

```typescript
import AnthropicAws from "@anthropic-ai/aws-sdk";

const client = new AnthropicAws();
```